An inspector spots a bad bearing seat on Monday. On Wednesday, tracing the lot shows that some units are already at a customer's site. An operations analyst later asks which day starts the count toward finding another supplier.

Wednesday does. The `ncr-writeup` skill in Claude for Manufacturing stamps `escape_detected_at` on the nonconformance report (NCR) when containment first places parts at or past a customer. That moment starts the escape-to-RFQ window, which runs from escape detected through the supplier-caused determination to the issuing of a request for quote. It is not the same moment as `found_at`, a separate timestamp on the NCR. The stamp goes on when the placement happens because it cannot be reconstructed afterwards. The `root-cause-capa` skill then carries it forward onto the supplier-caused flag.